**Our engineers attach source files all day in the unified Claude experience. I assumed every attachment waits for our server's verdict before it's saved. True?**

Often not, for plain text and code files. File checks, the Claude Enterprise beta that lets your AI security server allow or deny claude.ai uploads, make an exception for files the app reads itself. In the unified Claude experience the app usually does exactly that and sends the file's text with the message. That text gets no file check and can be stored before your server answers.

Sometimes the app uploads a copy as well, but denying the copy might not stop the text. Only a prompt check can see it, perhaps partly or not at all when it's long, so keep **Check prompts and tool calls** on.